# Where Claude for M365 sends sign-in credentials

Claude for M365 is the set of Claude add-ins that run inside Office apps. The add-ins are served from `https://pivot.claude.ai`, and they keep sign-in credentials in browser storage on each user's device. As a rule, a credential travels to the services that the sign-in is for.

The route depends on the sign-in type. With Bedrock, the add-in passes the user's Entra ID token to AWS, and AWS exchanges it for short-lived credentials. With a Claude account, the token has two additional destinations. It accompanies feature-flag requests, the requests in which the add-in asks `claude.ai` which features to show. It also goes to Anthropic's server at `pivot.claude.ai` while the user dictates, and that server uses it to open the connection to Anthropic's transcription service.

The rule has two exceptions, and both involve query strings.

The first concerns the manifest, the file that tells Office which URL to open. A credential written into the query string of the manifest URL reaches `pivot.claude.ai` every time the add-in loads, and the server's request logs record it.

The second concerns Vertex AI. That sign-in returns Google's one-time authorization code to `pivot.claude.ai` in the query string, where request logs can record it. The code alone cannot be exchanged for a token, because the exchange also needs the organization's OAuth client secret. This links the two exceptions: since the logs can hold the code, the client secret has to stay out of the manifest URL query string, along with every other credential.